Replacing a credential in a Claude Managed Agents vault (beta) without changing the server URL or secret name works because archival releases that identifier for reuse. This matters when a locked structural field such as `token_endpoint` or `client_id` has to change: archive the old credential, then create a new one. You can still see which server or secret the archived record was for. The released identifier is called the credential key, either `mcp_server_url` or `secret_name`.